**Q: Nevis connector, task tools. Which ones?**

Five tools in the Nevis MCP connector deal with tasks themselves:

- nevis_create_task
- nevis_get_task
- nevis_list_tasks
- nevis_update_task
- nevis_delete_task

Their names correspond to creating a task, retrieving one, listing tasks, updating a task and deleting one. The connector is the integration that lets you work with Nevis, a wealth management platform, from Claude, and reviewing and updating tasks is among the uses named in its Claude marketplace listing. Comments on tasks have a separate creation tool, nevis_create_task_comment. You need an active Nevis account to use the connector.